A ferry operator serves its timetable tools to Claude from one Docker Compose machine plus two more that were added later. The developer wants to bring up a fourth machine with a different certificate setup and assumes that there is room.

On an MCP tunnel in Claude Enterprise, there isn't. Pods and hosts both count as tunnel clients, and when all installs together run more than three, a client can be refused. A certificate option change adds a second install beside the first, and both count toward the tunnel limits.

With two added hosts, remove one added host before you add the second install. The removal is temporary. If the second install has passed the setup page's tool call test, you add that host back near the end of the change, with the second install as its first host.